An agency manager handles ClickFunnels workspaces for several clients. She wants Claude's help with just one of them, a bakery, and she wants it to read store data there while being able to edit emails.

The ClickFunnels connector for Claude puts these choices in the connection step. When connecting, the user chooses exactly which workspaces Claude can access and grants read/write permissions category by category. The manager would select only the bakery's workspace, grant read permission for the store and grant write permission for emails. According to the connector's listing, access is scoped to those grants on every request, so Claude can never reach workspaces that the user didn't authorize. Her other clients' workspaces, left unselected, fall outside the grant.